# Design note: the scenario comes before the config

In Anthropic's agent-sdk-workshop repository, a breakout is an agent for one use case that attendees run and then refine. An author who adds a new one settles three questions first and records the answers in the breakout's README before editing `config.py`.

The first question is the agent's job, stated in a single sentence. "Triages incoming support tickets", "Prepares account briefings before renewal calls" and "Diagnoses production incidents" are all the right size. The second is the data the agent needs, which can be found by asking what a person doing this job would have open on their screen. The third is the interesting judgment call.

That judgment call is what makes a breakout good. It is a situation in which the obvious move is the wrong one, and an agent with a well-written prompt notices. Attendees spend their iterations working toward an agent that catches it.

Two later choices follow from this design.

One concerns the mock data, the JSON files in the breakout's `data/` directory. The edge case has to be present in those files. Suppose the judgment test is "account looks healthy but sponsor left". The sponsor's departure must then be something the agent can find in the interaction history.

The other concerns the starting config. It should run out of the box and give plausible output, yet fall short on purpose. The gap is what attendees close, for instance by adding a sub-agent or by adjusting the prompt.